A support engineer is told that translated captions in a Windows training app sometimes look wrong and sometimes fail. To investigate, he wants to see the untranslated words and to learn which languages were involved when an error occurred.

Two handlers of the `TranscriptionManager` class cover this in the live transcription example for the Windows Video SDK, found in the partner-built Zoom plugin in Anthropic's knowledge-work-plugins repository. `OnOriginalLanguageReceived` handles the original-language message, before translation, and prints its text with the prefix `[Original]`. `OnError` receives two `ILiveTranscriptionLanguage*` arguments, the spoken language and the transcript language:

```cpp
void OnError(ILiveTranscriptionLanguage* spoken,
             ILiveTranscriptionLanguage* transcript);
```

It prints "Transcription error" and then logs the name of each language that is not null, using `getLTTLanguageName()`. The SDK callbacks `onOriginalLanguageMsgReceived` and `onLiveTranscriptionMsgError` forward to these two handlers.